**Q: Can a mod that one of my developers installs in Claude Code approve a tool call that our `deny` rule refuses?**

By default it can't, provided the built-in guard loads. The guard, `sec-default@builtin`, is a mod that Claude Code loads ahead of every user-installed mod (a plugin that runs code inside Claude Code). It loads on machines with managed settings or a `managed-mcp.json` file, and in sessions on `/login` credentials for a Team or Enterprise plan. There, `deny` rules take precedence over a user's mod for the tool calls that Claude makes. An administrator can set `allowModsToOverrideDenyRules` to let a user's mod approve some calls that a `deny` rule refuses. This precedence concerns Claude's calls only: a mod's own calls, such as `$.fs.read`, can skip permission rules.